**Q: My generated spreadsheets look so plain! I'd like a bold, colored, centered header cell and a wider column. What does the excel-demo xlsx skill use for that?**

The xlsx skill in the excel-demo of anthropics/claude-agent-sdk-demos formats cells with three classes from `openpyxl.styles`: `Font`, `PatternFill` and `Alignment`. They are assigned to a cell's `font`, `fill` and `alignment` attributes. Column width is set separately, through `sheet.column_dimensions`.

```python
from openpyxl import Workbook
from openpyxl.styles import Font, PatternFill, Alignment

wb = Workbook()
sheet = wb.active
sheet['A1'] = 'Hello'

sheet['A1'].font = Font(bold=True, color='FF0000')
sheet['A1'].fill = PatternFill('solid', start_color='FFFF00')
sheet['A1'].alignment = Alignment(horizontal='center')
sheet.column_dimensions['A'].width = 20

wb.save('output.xlsx')
```

Here cell A1 gets a bold font with color `FF0000`, a solid `FFFF00` fill and horizontal centering, while column A gets a width of 20.